# How to roll out a GitHub-hosted plugin marketplace in Claude Code

These steps assume that your plugin catalog, `marketplace.json`, is already in a GitHub repository called `your-org/your-marketplace`.

**1. Check what users need.** Each person must have `git` on their machine. If the repository is private, grant them access to it as well.

**2. Send the add command.** Users run it inside a Claude Code session:

```
/plugin marketplace add your-org/your-marketplace
```

**3. Pin a branch or tag if you want one.** A suffix of the form `#<ref>` selects a particular branch or tag, and it works for GitHub marketplaces and for marketplaces added by git URL. To put users on `stable`, send this command instead:

```
/plugin marketplace add your-org/your-marketplace#stable
```

**4. Send the install command.** A plugin is identified by two names joined with `@`. The first is the `name` of the plugin's entry in the catalog, and the second is the top-level `name` in `marketplace.json`:

```
/plugin install code-formatter@your-marketplace
```

**5. Register the marketplace for a whole repository, if that fits your team.** When your users all work in one repository, they don't each have to type the add command. Open a shell in that repository and run this once:

```bash
claude plugin marketplace add your-org/your-marketplace --scope project
```

The command writes `.claude/settings.json`. Commit that file, and Claude Code registers the marketplace for every teammate who trusts the folder. This command runs from the shell, whereas the commands in steps 2 to 4 are slash commands typed in a session.